A URI that corresponds to no resource is, in semantic terms, a bad parameter supplied by the client. JSON-RPC already has a standard code for bad parameters, and the TypeScript SDK for the Model Context Protocol (MCP) was already sending that code when a resource could not be found. Those two reasons led the MCP proposal SEP-2164, created on 2026-01-28, to pick Invalid Params, numbered `-32602`, as the resource-not-found error.